Claude for Financial Services is Anthropic's offering for banks, insurers, asset and wealth managers, and fintech firms. It is a single package with four parts: Claude's models, Claude's apps, financial data plugins, and implementation support. Anthropic states that the goal of the package is to help these firms serve clients, analyze markets, and manage risk faster.